Two dashboards are kept privately in the user's own Claude artifact store, while other outputs arrive as files and pages that the user puts in place personally. The reason for this hand-back is that Microsoft 365 is read-only by default in the plugin. Both arrangements are described in the README of Claude for Manufacturing, Anthropic's plugin in the claude-plugins-official repository.